The Zoho Books plugin for Claude retrieves key financial reports on request. According to its Claude marketplace listing, a user can ask for the Profit and Loss, Balance Sheet, Cash Flow or Aging reports. Each request can cover any period, and the reports can be compared across periods. The listing calls this feature "Get your key reports".